At the end of each month, Paulo, a bus driver, sits down to review the basics: how much is in his account, what moved through it, which bills are due, and how his savings and investments look. He wants to know whether his bank's plugin for Claude lists tools for these everyday areas.

Paulo banks with PicPay, and the PicPay plugin on the Claude marketplace lists these five tools alongside its card, Pix and Open Finance tools:

```
balance_account_get
statements_list
bills_slips_list
investments_list
piggy_list
```

Their names refer to the account balance, statements, bill slips, investments and piggy banks. PicPay's Portuguese description calls the piggy banks "cofrinhos" and says that agents can manage them and check balances in real time, with the user kept in control through approval on a mobile phone.